Three self-descriptions in the Global Premier tier of the Claude marketplace's Service partners page can be matched to their firms. The claim of more than 60 years of domain knowledge paired with applied AI comes from Boston Consulting Group. Helping clients "modernize technology, reimagine processes and transform experiences" is how Cognizant states its work. The firm that introduces itself as "a global consultancy" is Bain & Company.